**Timeline: how Vambe adopted Claude**

The Claude Platform case study on Vambe, a Chilean startup that automates sales conversations in messaging apps, gives the following stages and durations without calendar dates.

**During development.** Vambe's team tested several AI models. According to the case study, Claude consistently outperformed on five tasks central to commercial automation: checking inventory databases, calculating pricing, booking appointments, updating customer relationship management systems (CRMs) and processing payments.

**The Sonnet 3.5 launch.** Vambe had built its product vision around function calling, meaning AI agents that execute actions and do not merely answer messages. Co-founder Diego Chahuán recalled trying Sonnet 3.5 when it launched: "From the very first moment we tried it, it felt like discovering fire." The team could then chain multiple API calls, handle edge cases it had written off as impossible, and trust the AI to process payments or book appointments without human verification at every step.

**Within two weeks.** Claude was running in production at Vambe.

**Three weeks.** This was the full span from the decision to full deployment.

**At the time of the case study.** Vambe's developers were using Claude Opus 4.5 and Claude Code. The company's immediate focus was Brazil, the largest market in Latin America.

**Under exploration.** Apart from geographic expansion, Vambe was exploring three directions: predictive customer insights, voice interactions for phone-based sales, and agentic workflows that coordinate both customer-facing and internal operations.